Henrik, a freelance developer, sometimes starts Claude Code for a client who wants British spelling in all comments. He needs one extra sentence of guidance supplied at launch, with everything else about Claude's instructions left intact.

Writing a custom output style, a Markdown file that sets Claude's role, tone, and format, is more than this calls for. It can also take something away: on Claude Code's full system prompt, a custom style omits the section of built-in software engineering instructions unless its `keep-coding-instructions` field is `true`.

The `--append-system-prompt` flag matches his need. It is for an addition to Claude's instructions that is passed when starting Claude Code, and it appends to the system prompt without removing anything. Henrik passes his spelling sentence with `--append-system-prompt` whenever he launches Claude Code for that client's work.